**Q: The balance on our Claude for government Billing page dropped more than I think my team used. Isn't that number ours alone?**

It may not be. The balance belongs to the billing account, the funding pool that pays for one or more organizations in your tenant, and it is shared by every organization the account funds. If your organization manages an account that other organizations are also on, their spending comes out of the same balance you're looking at, so its movement won't match your own consumption. To see what your organization itself used, go to the Analytics page. Credits that expire unspent also leave the balance, and the "Used and expired" line beneath it shows that amount.